Construction site reports range from two lines to forty pages, and a Claude-powered tool turns each into a hazard summary that a second model then scores. The developer's budget note lists a single average token count for the summarizer alone.

Two things are missing from that note. In a model-graded eval, the grading model (the judge) consumes tokens too. Tokens per case are therefore measured from the rows of the pilot, the small trial run, as the app's input plus output, plus the judge's input and output. The judge terms drop out only when no model does the grading.

The note also needs the spread along with the mean, reported per case in this form:

```
min / median / max
```

With reports this uneven, the three numbers show how far a long report sits from a typical one.